**The CSRF attack described in the Zoom plugin's state-parameter page**

The OAuth state-parameter page of the Zoom plugin, a partner-built Claude plugin in anthropics/knowledge-work-plugins, lays out how a Cross-Site Request Forgery (CSRF) attack works when a flow has no `state` parameter. First the attacker initiates an OAuth flow and receives an authorization code in the callback. Next the attacker tricks the victim into visiting the callback URL carrying the attacker's code. The victim's app exchanges that code and links the attacker's Zoom account to the victim's app account. According to the page, the attacker then has access to the victim's app data.